Whenever a song-arranging assistant changes model, its code wipes all stored reasoning "to start clean". Sessions usually run on Claude Fable 5.1, use Claude Opus 5 for one transposition request, and then come back. Users complain that the assistant loses its thread about the harmony.

The wipe is what loses it. On the Claude API this round trip costs nothing if the client keeps the history intact. Back on Claude Fable 5.1, every `thinking` block is read again: those from before the switch, Claude Opus 5's own block, and those produced after the return. This was observed through four turns, and a turn from another model did not break the chain of Claude Fable 5.1 blocks.

Sent to the older model, the same history drops exactly the Claude Fable 5.1 blocks for that call and keeps its own. The fix is to remove the wipe.